Inference hooks deliver a governed prompt from a Claude Enterprise organization as an HTTPS `POST` that Anthropic sends to the AI security server endpoint the organization has configured. The body of that request carries the conversation transcript. After the organization generates its signing secret, every request is signed according to the Standard Webhooks specification, which lets the server verify that Anthropic sent it.